**Worked example: one MCP authorization with a URL as the client ID**

This example follows the flow in SEP-991, a Model Context Protocol (MCP) proposal created 2025-07-07 and now kept as a historical record; the current MCP specification is authoritative. SEP-991 proposed adopting OAuth Client ID Metadata Documents (draft-parecki-oauth-client-id-metadata-document-03) as an extra registration mechanism, in which an HTTPS URL identifies the client and leads to a JSON document describing it.

Suppose a client hosts its document at `https://app.example.com/oauth/metadata.json`, and a user starts a connection to an MCP server.

1. The client sends an authorization request to the authorization server with these parameters:

```
client_id=https://app.example.com/oauth/metadata.json
redirect_uri=http://localhost:3000/callback
```

2. The authorization server authenticates the user and notices that the `client_id` has the form of a URL.

3. It fetches that URL and receives JSON with fields such as `client_id`, `client_name` and `redirect_uris`:

```
GET https://app.example.com/oauth/metadata.json
```

4. The server validates the document and the request. When validation succeeds, the user sees a consent page that displays the `client_name` from the document.

5. The user approves access, and the server delivers an authorization code through the `redirect_uri`, here `http://localhost:3000/callback`.

6. The client exchanges the code for an access token, presenting `https://app.example.com/oauth/metadata.json` as its `client_id` once more.

7. The client attaches the access token to its MCP requests, and the MCP server responds.

Afterward, the authorization server keeps the fetched document in a cache for future requests, following the HTTP cache headers that came with it.